An open-source maintainer runs a dependency-review agent by hand, with her repository mounted and credentials attached. She wants it to run weekly and wonders whether the scheduled version can keep that setup.

It can. In the Claude Managed Agents beta, a deployment starts sessions on a schedule, and CreateDeployment supports optional session config the same way CreateSession does. That includes `resources` such as a GitHub repository, `vault_ids` (vaults hold credentials for MCP auth and environment variables), and `budget`, a spending cap with its amount in cents.

```json
{
  "name": "Weekly dependency review",
  "agent": "agent_abc123",
  "environment_id": "env_abc123",
  "resources": [
    { "type": "github_repository", "url": "https://github.com/owner/repo", "authorization_token": "ghp_..." }
  ],
  "vault_ids": ["vlt_abc123"],
  "budget": { "type": "limit", "max_list_cost": { "amount": "500", "currency": "USD" } },
  "schedule": { "type": "cron", "expression": "0 20 * * 5", "timezone": "America/New_York" }
}
```

The `"500"` above is $5.